A clause can be enforceable and still be why a customer can't leave a vendor or why finance is surprised by a renewal. Terms on data exit, auto-renewal and price escalation most often fit that pattern, scoring low for legal risk but at the highest level for business friction. So claims the saas-msa-review skill in Anthropic's claude-for-legal repository, which scores SaaS findings on both axes and directs Claude to present these three kinds using the business-friction rating rather than the legal rating.